In some Claude Team and Enterprise organizations, every user can open the Desktop Extension directory in the Claude Desktop App and install the ToolUniverse scientific tools extension without an Organization Owner adding it to the team. They use the ordinary individual path through Settings > Extensions and "Browse extensions". This is the case when the organization does not restrict desktop extensions. An Owner can confirm it at Admin settings > Connectors > "Desktop" tab, where the toggle for the Desktop Extension Allowlist, labeled "Allowlist", is off.